# What `/add-dir` does for a subdirectory in Claude Code

Claude Code's working directory is the directory where you started `claude`, and the session already has file access to everything beneath it. When you run the `/add-dir` command on one of its subdirectories, such as `packages/app` in a monorepo, the command therefore grants no new access. Its only job in that case is to load the subdirectory's skills, commands, and agents, which come from its `.claude/` content.

Before loading anything, Claude Code finds the directory's real location, meaning the path with every symlink resolved, and checks that this location lies inside the working directory. If Claude Code can't determine that location, it loads nothing and prints:

```text
packages/app couldn't be resolved to a real location, so its skills, commands, and agents weren't loaded. Check that it is a directory inside the working directory and try again.
```

The message has a narrow meaning. Your file access to `packages/app` is the same as it was before you ran the command, and only the `.claude/` content was skipped. To recover, confirm that the path names a real directory inside the working directory, then run `/add-dir` a second time.

Older releases had one case where this advice didn't work. Before v2.1.261, a working directory on a `/net/<host>` automount produced this message for every `/add-dir <subdirectory>`. Claude Code declines by design to resolve paths on such an automount, so nothing was wrong with the directory and running the command again couldn't change the result.